A training coordinator at a publishing house is drafting an announcement. Staff take courses in Claude Academy, and she needs to tell them exactly what help from Claude they will get there once the company's Owner allows it.

The Owner's switch is Claude in Academy, an organization setting on Team and Enterprise plans. With it on, five features become usable:

- Ask Claude, for questions about what is being learned
- Chat with Claude, for suggestions on what to learn next
- Visualize, which turns a lesson passage into a diagram
- Quiz me, a test on a lesson passage
- Knowledge checks, a chat with Claude that gives feedback on understanding

Her announcement should carry two conditions. A user needs an eligible seat in the organization, and must be signed in to Claude Academy while using the features.